**When a host's admin blocks a Zoom SDK Key**

Whitelisting by the host's admin is what an app needs once that admin has blocked its SDK Key, so the step to take is contacting them. The Zoom plugin in Anthropic's knowledge-work-plugins repository lists this situation among the system errors of the Zoom Meeting SDK for Web, the range that starts at 6000. The SDK identifies it as BLOCKED_BY_HOST_ADMIN, with the numeric code 6603.